**Which Rust SDK release added the 5-6 models**

Thinking titles (in beta), a new stop reason and two new models all reached the Anthropic SDK for Rust together on 2026-12-21. The stop reason was `schema_enforcement_failed`. The models were an Opus and a Sonnet, identified as `claude-opus-5-6` and `claude-sonnet-5-6`. The release that delivered this group of API additions was version 0.4.0.